**SEP-2106: tasks for SDK maintainers**

SEP-2106, the Final Model Context Protocol (MCP) proposal created 2026-01-06, assigns SDKs a type update: generated types should use `unknown` for `structuredContent` and open-ended definitions for `inputSchema` and `outputSchema`. Because the `structuredContent` change is source-breaking for typed consumers, maintainers SHOULD document the migration in their release notes. Where it is ergonomic, they SHOULD also provide typed helpers, for example generics over a tool's `outputSchema`, so that consumers do not have to write narrowing guards (checks on a value's shape before property access) by hand.